**Q: I assumed I'd be writing the system prompt from a blank page in the agent-sdk-workshop's Account Intelligence breakout. Is that so, and how is the briefing laid out?**

You don't start from blank. The Account Intelligence Agent, which briefs an account executive ahead of a renewal call, comes with a starting system prompt that you tune. That prompt includes the instruction "don't just summarize the data, interpret it." It also includes an output template with four parts: HEALTH/SIGNALS/RISKS/PLAY. One suggested experiment is to remove the template and see whether the output gets muddier without it. To judge the effect, send the same request both ways, for example "Brief me on Pelledryn Data Sciences (A-2201) before Friday's renewal call", and compare the two briefings.